**Worked example: resuming a Claude Managed Agents session after a dropped connection**

A TypeScript client loses its stream during a session. It opens a new one with `client.beta.sessions.events.stream(session.id)`, which buffers on the server, and then walks `client.beta.sessions.events.list(session.id)` before reading live events. A `seenEventIds` set lets it discard repeats as the live stream catches up. Suppose the history holds these items, among others.

- **A `user.message` with no `processed_at`.** That field is the ISO 8601 time at which an event finished processing, so its absence means the message is still queued. The client runs `if (!event.processed_at) continue` and keeps the ID out of `seenEventIds`. Recording it would cause the processed version, which the stream sends later, to be filtered out as a duplicate.
- **Tool call A, followed by its result.** It needs no further action.
- **Tool call B, with no result, which the client's own record lists as started.** The client doesn't start it again.
- **Tool call C, with no result and no local record.** The client answers this one.
- **A latest `session.status_idle` event with `stop_reason.type` equal to `'requires_action'`.** The session status reads `idle`, yet that status alone doesn't mean the turn is over. The client follows the `stop_reason` of this most recent idle event and keeps listening.

Later the stream goes quiet and ends with no error and no terminal event. Since the server can do that, the client repeats the whole sequence, exactly as it would if the stream had thrown.